Worker teardown in a self-hosted Claude Managed Agents environment (beta) matters for memory stores. The worker normally deletes its working copy under `/mnt/memory/` when it finishes with a session, but a worker that exits without running its teardown leaves the copy behind. The developer is responsible for cleaning up such leftovers, for the permissions on that path, and for isolation between sessions that share a filesystem.